The browser use tool on Claude Platform gives Claude a way to navigate, read, and interact with webpages. The browser itself belongs to the developer: your own application runs it. Claude approaches a page in two ways. One is the page's structure, which covers the accessibility tree, elements, forms, and tabs. The other is visual, using screenshots and viewport coordinates.